A bike-share operator has exactly 1,000 depot and kiosk networks permitted to call Claude, and a carrier change means 600 of them get new addresses. One big update is refused.

On the Admin API's IP allowlist endpoints (beta, header `admin-ip-allowlist-2026-10-22`), each range added or removed is one change, and a request can make at most 450. Swapping 600 ranges is 1,200 changes, so it takes several writes:

1. Read the list and pick up to 450 changes, adding ranges before removing the ones they replace.
2. Send the full list with those changes.
3. Continue from the response's ranges and `ip_ranges_version` until the target is reached.

Every intermediate list takes effect, so each must keep the sender's own address.

This operator's list is already at the 1,000-range limit, with no room for old and new together. It must first remove unused ranges or combine several into a broader one.